A developer whose MCP server uses lazy authentication can support Claude's automatic sign-in for an organization's users, because the two work together. An authless server is a different case, as the feature doesn't apply to it. The feature in question is Enterprise Managed Auth, which Claude calls auto-connect and offers on its Team and Enterprise plans.